Personal data and case data are not transmitted, not stored and not sent to third parties, according to the Claude marketplace listing of a plugin that helps with state licensing-board matters. The plugin making that claim is BoardWise, an MCP server described as read-only and educational, which Claude can use on behalf of nurses, physicians, pharmacists, social workers, CDL holders and other licensed professionals.